**I assumed Anthropic's Ruby gem pulls in a third-party HTTP client and comes untyped, like a lot of API wrappers. True?**

Neither assumption holds. For its HTTP transport, the Anthropic Ruby SDK for the Claude API relies on `net/http` from Ruby's own standard library. Connection pooling is layered on top through the `connection_pool` gem, so that is the name to look for if you want to know how connections are pooled.

On the typing side, the library ships with comprehensive types and docstrings in three formats: YARD, RBS, and RBI. All three come with the SDK, which runs on Ruby 3.2.0 or higher.